Some items in a store's inventory have too little history to support a forecast. For those, the gap is reported SKU by SKU, that is, for each individual stock item, and no made-up number fills it. The instruction to Claude reads: "Do not invent a velocity, a lead time, or a stockout date." It appears in the restock skill of Anthropic's Small Business plugin, where velocity means an item's rate of sale.